**Q: I assumed trimming tool results on every turn is the cheapest approach for a Claude API agent loop. Smaller context, smaller bill, no?**

Each prune edits the history and costs a prompt cache miss, so timing matters. The pattern to use for client-side pruning is called jagged compaction: let bulky tool results build up, then drop them in a single pass, for example at a task boundary. Between prunes, the existing message array stays byte-identical, which protects the cached prefix. Each boundary prune costs one cold cache miss, and then cache reads pick back up.

In the Claude Cookbook's August 9, 2026 cost guide, pruning only at claim boundaries came out 29% cheaper than unmanaged context. On models that run a preserved thinking check, drop the affected thinking blocks when pruning, or the next request can be rejected.